Every request from a new real-estate listing generator fails in the same way. The developer shortens the prompt, restarts the service and re-exports his credentials, yet the reply never changes: `"Outbound web identity federation is disabled for your account"`.

He has hit the most common setup error on Claude Platform on AWS. Outbound web identity federation is an AWS STS capability that the platform's gateway relies on to mint a JWT for Anthropic, and it is off by default in every AWS account. Until someone enables it, all requests return that message whatever they contain, which explains why editing the prompt made no difference. The remedy is a single AWS CLI command, needed once for the account:

```bash
aws iam enable-outbound-web-identity-federation
```

He can check the result afterwards with `aws iam get-outbound-web-identity-federation-info`.